Emre Yamangil is Principal Machine Learning Engineer at EvenUp, the company that builds an AI platform for personal injury law firms. His team used Claude to build an AI cost-and-forecasting system. Anthropic's customer case study on EvenUp reported that this system now steers the company's model decisions. Yamangil also said of EvenUp's approach, "Cost is something you engineer."